**Null-safe cost and time in a shell script for Claude Code**

When a shell script must show estimated cost and elapsed time in the Claude Code status line (the bar at the bottom that displays a script's output), it has to read the session JSON on stdin, cope with null values and format a dollar amount. `input=$(cat)` handles the reading, a `// 0` fallback in each `jq` filter handles nulls, and `printf '$%.2f' "$COST"` handles the formatting. These are the key lines of the Bash cost-tracking example, with `MODEL`, `MINS` and `SECS` set elsewhere in the script:

```bash
input=$(cat)
COST=$(echo "$input" | jq -r '.cost.total_cost_usd // 0')
DURATION_MS=$(echo "$input" | jq -r '.cost.total_duration_ms // 0')
COST_FMT=$(printf '$%.2f' "$COST")
echo "[$MODEL] 💰 $COST_FMT | ⏱️ ${MINS}m ${SECS}s"
```